For as long as a Claude Managed Agents session lives, a secret that appeared in its conversation text can be read back through the API. The persistence applies to both places where a developer might be tempted to write "use this token for the billing API": the system prompt and user messages. Embedding a key there looks like a workaround for credential delivery, but it leaves a durable copy in the session. Supply the credential another way, such as a host-side custom tool, whose authenticated call runs in your process rather than in the agent's container.